**What is a "federation issuer," anyway?**

I inherited our Anthropic organization's setup and keep running into this term among the Claude API's beta organization endpoints. Is it a kind of API key or user account?

**Answer:** Neither. A federation issuer is a record of an external identity provider (IdP) that your organization trusts for the RFC 7523 jwt-bearer grant. The Claude API represents it as a `BetaFederationIssuer` object, a registered external OIDC identity provider with an ID starting `fdis_`. Its `issuer_url` must match the JWT `iss` claim exactly. To read one, call `GET /v1/organizations/federation_issuers/{federation_issuer_id}` with an `org:admin`-scoped OAuth access token rather than an Admin API key, which isn't accepted.